A request to start captions produces two possible events in the Zoom Windows Meeting SDK: one for the request and one for its approval. When someone asks to start captions, the listener gets a pointer to an `ICCRequestHandler` through `onStartCaptionsRequestReceived(ICCRequestHandler* handler)`. Approval of a caption request arrives without any arguments through `onStartCaptionsRequestApproved()`. The Zoom plugin's Windows captions guide, in Anthropic's knowledge-work-plugins repository, shows both on a listener derived from `IClosedCaptionControllerEvent`.